The thread-to-session store in the copilot-kit-ag-ui quickstart links each AG-UI thread to its Claude Managed Agents session. It is the bounded in-memory default of the `@ag-ui/claude-managed-agents` adapter, and `index.ts` wraps it only to log the Console trace URL of each new session. A server restart therefore starts fresh sessions, and the old ones are not deleted. The quickstart calls this fine for a demo but not for production, and the adapter accepts a persistent `sessionStore` for cases where it matters.